The owner of a small language school publishes both quick clips and twenty-minute lessons on YouTube. He has three questions before planning the next term: which format is doing better, how to find out whether a different title or preview image would help, and how many visitors to the school's website come from the videos.

YouTube Analytics - Automations.app, a plugin in the Claude marketplace, addresses each of these according to its listing. The listing says that the plugin compares Shorts with long-form videos carefully, which covers the format question. It designs title and thumbnail tests, which covers the second question. It also measures website traffic "without overstating attribution," attribution being the credit assigned to a video or channel for a visit. That last point matters to the owner, who wants a traffic estimate that does not give the videos more credit than they earned.